A deployment in Claude Managed Agents, a beta part of the Claude API, is a configured instance of an agent. It binds that agent to everything needed to run autonomously: an environment where sessions run, credentials, initial events and a schedule, which is optional. The API represents a deployment as a `BetaManagedAgentsDeployment` object whose `type` is `"deployment"` and whose ID looks like `depl_011CZkZcDH3vPqd7xnEfwTai`. For example, a deployment named "Daily order report" can pair an agent with an environment and the instruction to compile yesterday's orders.